**Q: For consistency I set `daemon=True` on all my threads. Any harm in that? They handle approvals and custom tools for a Claude Managed Agents session with async tools, in Python.**

Yes: the program would no longer wait for a running tool at exit. Anthropic's example client uses different settings on purpose:

```python
approval_lock = threading.Lock()

threading.Thread(target=confirm, args=(event,), daemon=True).start()  # approval
threading.Thread(target=run, args=(event,)).start()                   # custom tool
```

Tool threads (`run`) are non-daemon, so a running tool finishes before the program exits. Approval threads (`confirm`) are daemon threads, so an unanswered approval doesn't hold up the exit. Since several calls can wait for a decision together, `confirm` wraps your `approve(call)` function in `with approval_lock:`, and a person sees one approval at a time.